Reviewed is a value that someone can attest for an information-only control on the Security posture page. It has no string of its own among the three documented attestation values in the Activity Feed of Anthropic's Compliance API. A search of `org_security_control_attestation_updated` activities for such an attestation should look for the string that Completed also uses, because the feed records Reviewed with `status` set to `completed`.